**Getting a future from the default Java client**

By default, a Claude API request made with the Anthropic Java SDK is synchronous: `client.messages().create(params)` on an `AnthropicClient` hands back the finished `Message`. To run a request asynchronously from that same client and receive a `CompletableFuture`, insert the `async()` method into the call chain. In this comparison, `client` is an `AnthropicClient` and `params` is a `MessageCreateParams`:

```java
// Synchronous
Message message = client.messages().create(params);

// Asynchronous
CompletableFuture<Message> future = client.async().messages().create(params);
```